**Q: Our incident threads are messy. People write "Mitigated?" or drop in to ask "any update?". How does the On-Call Kit tell Claude to read messages like that?**

Anthropic's On-Call Kit covers this in its ONCALL.md policy template under the rule "No verdict is a verdict." Absent evidence never moves state. The template names three messages that change nothing about what Claude reports: "Mitigated?" with a question mark, "duplicate of INC-…", and a status line that can't be parsed.

A person asking "any update?" is posing a question, which the policy does not count as an update. It therefore doesn't reset the quiet clock, the measure of how long a record or thread has been silent. If a thread's only recent message is that question, the thread is still quiet.